**Q: I've got an agent in Claude Managed Agents already and just want Terraform to look it up. What do I use, and what do I have to pass in?**

Use the `anthropic_beta_agent` data source from the Anthropic Terraform provider. It reads a Claude Managed Agents `agent`, and it needs exactly one argument: `agent_id`, a String holding the unique identifier of the agent you want to retrieve. The other two arguments, `version` and `betas`, are optional.

```hcl
data "anthropic_beta_agent" "example" {
  agent_id = var.agent_id
}
```

Install the provider with `source = "anthropics/anthropic"`, which is its only official source address. Keep in mind that the provider is in public beta, so Anthropic warns that breaking changes may require updates to your configuration.